The developer of a recipe-planning app turned on automatic backup for declined requests without choosing any models. Her main requests set `speed: "fast"`, and she now wants backup answers held to standard speed, but she finds nowhere to say so.

She is using server-side fallback on the Claude API, which retries a refused request on another model, with `fallbacks: "default"`. Under that setting no entry can set `speed`. The attempt follows the general rule: it runs and is billed at fast speed when the request asks for fast and she has fast mode on that model, unless its fast mode rate limit is reached.

To control the speed, she names her fallback models instead of using `"default"`. Each named entry can then carry a `speed`, which overrides the general rule. An entry with `"standard"` runs at standard speed, and one with `"fast"` runs fast only.